`AnthropicLimitedAccess` is the policy to attach, instead of `AnthropicInferenceAccess`, when one workload on Claude Platform on AWS runs inference and also uses Claude Managed Agents. This AWS managed policy keeps all the inference policy's actions and adds every action for agents, sessions, environments, vaults, memory stores, webhooks and self-hosted environment work. Two details deserve attention before attaching it. It allows `AssumeConsole`, the action that opens the Claude Console, only under a condition, and it carries the broad `Get*` and `List*` read wildcards.